The tool loop in a recipe chatbot answers every tool call it sees by running a handler and sending back output. After adding web search, the developer wonders what handler to write for it and what reply to send. None is needed.

Web search is a server tool on the Claude API, meaning the API runs it internally. A client `tool_use` block asks the developer's code to run something and return a `tool_result`. A `server_tool_use` block does not: the developer sees the call and its result in the response without handling execution.

The result has its own block type, `web_search_tool_result` for web search. It follows the `server_tool_use` block in the same assistant turn, and its `tool_use_id` identifies the call it answers. The chatbot's loop should produce `tool_result` blocks only for `tool_use` blocks and can match search results to calls through `tool_use_id`.